**My draft bypass list for our MCP tunnel has three hosts: both relays and `api.anthropic.com`. Tenant Restrictions is on. Anything wrong?**

Remove `api.anthropic.com`. With Tenant Restrictions and a TLS-intercepting forward proxy, that host must remain under interception for a Claude Enterprise MCP tunnel, even when you exempt the tunnel client. The exemption should name only these, limited to the tunnel stack's egress addresses:

```
elm.relay.anthropic.com
maple.relay.anthropic.com
```

Then confirm that the organization that owns the tunnel is included in your Tenant Restrictions list. Since the proxy keeps intercepting `api.anthropic.com`, have it pass the `anthropic-beta` header unchanged in the setup component's requests and keep `Authorization` out of its logs.